**Letting evaluations choose the model, effort and prompt**

Deciding between a cheaper Claude model, a lower effort setting and a reworded prompt can be handed to a search that tests each option against an evaluation set. Such a search costs money, so this one begins with four questions to the developer, follows them with a plan, and holds off on all spending until that plan is approved. The tool is the `hillclimb` command, part of the Claude API skill, and Anthropic used it to drive two searches on tau2-bench retail on September 6, 2026.